A server that uses an AI model only to produce slides, diagrams, charts, UI mockups, logos, or other design assets can be listed in Anthropic's directories for Claude. The images have to come from a design-only workflow, and standalone image generation cannot be something the developer offers as a service in Anthropic's products. Other AI media generation needs Anthropic's express written permission: video generation or editing, speech-to-speech, text-to-speech, music, and non-design image models for text-to-image, image editing, or people generation. The Anthropic Software Directory Policy draws this line.